A real estate agent, Diego, juggles dozens of conversations in Zoom Team Chat. His assistant is building a small app to list those conversations and put a star on the channels and people tied to deals that are about to close.

The Zoom Team Chat API groups both needs under its Chat Sessions tag, which contains two operations:

```
GET   /chat/users/{userId}/sessions   getChatSessions
PATCH /chat/users/{userId}/events     starUnstarChannelContact
```

`getChatSessions` lists a user's chat sessions. `starUnstarChannelContact` stars or unstars a channel or a contact user, so one PATCH operation covers both directions and both kinds of target. Its path ends in `/events`, with no word for starring in it. Both paths take Diego's `userId` and follow `https://api.zoom.us/v2`. The Zoom plugin for Claude records them in `team-chat.md`, and exact scopes are on each Zoom API Hub operation page.